The Go worker's tool call limit, 325 seconds, decides when a hung MCP call fails if nothing else does. The situation is a self-hosted worker for Claude Managed Agents (beta), written with the Go SDK, that wraps an MCP server and uses an MCP client without a timeout. A call to that server that hangs remains unanswered until the limit fires, and the call then becomes an error tool result. The limit acts only as a backstop, a fallback for the timeout that the client lacks.